Longer and longer range work came within reach of models over the 12 months before Michael Truell's Q&A with Anthropic, and he said the change had been really consequential for his company. A lot of agentic capability, meaning the ability to act and take on whole tasks, now comes inside the models themselves, Truell explained. For that reason the co-founder sees every model release as opening new possibilities in Cursor, his AI coding platform.